The `k12-check-for-understanding` skill, one of Anthropic's agent skills for K-12 teachers, builds a 1–3 item formative check for a math standard and can present it as a slide deck. When the skill has found a Slides type, it tells Claude to create the deck from that type and to use the topic as the deck's title. Claude is then to follow the Slides type's own instructions for writing and formatting the deck.